`<issuer>/.well-known/jwks.json` is the key set that a receiver, meaning an MCP server or gateway, uses to verify agent identity tokens from a self-hosted Claude Managed Agents server. The issuer is the URL where you publish your public keys. If the server sets `jwks_uri`, the key set lives at that URL instead. The receiver picks the key whose ID equals `kid` in the token's header and accepts the request only if the signature verifies. RSA keys use `RS256`.